**`external_storage_id` format?**

*What does the ID for Get External Storage look like?*

It is a string that begins with `estrg_`, such as `estrg_01SDCCSbTxrXDpWc1phhtcfK`. You place it in the path of the Claude API's beta endpoint `GET /v1/organizations/external_storage/{external_storage_id}`, which retrieves one External Storage, a bucket in your organization's own cloud account that receives inference data from Anthropic.

One exception applies. When you call through Claude Platform on AWS, storage whose `provider_config.type` is `aws` is identified by its bucket ARN rather than an `estrg_` value, in the form `arn:<partition>:s3:::<bucket_name>`.